**Why a session could reach the proxy's secrets**

A session might read cloud secrets that belong to the self-hosted Agent Proxy for Claude Code, or come away with cloud credentials that remain usable without going through the proxy. The exposure exists because some calls don't carry a separate credential: they run as the proxy's cloud identity. Those are the calls that use an `aws_credentials` entry on AWS or a `gcp_access_token` entry on Google Cloud. The safeguard is to leave risky hosts, including key stores, STS, and IAM, off that entry's `allowed_hosts` list.